To let Claude Tag call Google Cloud APIs without storing a service account key in Claude, an admin connects a Google Cloud identity that uses workload identity federation. The person doing it must be an organization Owner or hold full Claude Tag management permission. The control to look for is **Connect a Google Cloud identity**, which sits in the **Cloud roles** section of the **Federated agent access** page in the admin settings.